# Design note: an MCP proxy that aggregates tools from several servers

This note covers a proxy that collects tools from several Model Context Protocol (MCP) servers and presents them as one list. It follows specification version 2026-07-28.

## Name collisions

Tool names are expected to be unique only within one server. An aggregating proxy or client MAY therefore meet duplicates, for example two servers that each expose `search`, and it SHOULD have a way to tell them apart. Prefixing each tool name with a server identifier is one such strategy, and this proxy adopts it.

The prefix does not come from the server `name` in `serverInfo`. Two servers can share that value, so it SHOULD NOT be relied on for disambiguation. The proxy assigns its own identifiers.

## Keeping prefixed names well formed

A tool name SHOULD use only ASCII letters, digits, underscore, hyphen and dot, with no spaces, commas or other special characters. A dot is thus a suitable separator, giving `wiki.search` and `tickets.search`. The prefix adds length, and the full name SHOULD still fall within 1 to 128 characters. Names SHOULD be treated as case-sensitive, so comparisons preserve case.

## Trust in annotations

A tool may carry `annotations`, optional properties that describe its behavior. For trust & safety and security, clients MUST treat them as untrusted unless they come from a trusted server. The proxy applies that rule per upstream server.

## Keeping the merged list current

For each upstream server that declared the `listChanged` capability, the proxy sends `subscriptions/listen` with `toolsListChanged: true` and receives `notifications/subscriptions/acknowledged`. Such a server SHOULD send `notifications/tools/list_changed` to clients with that stream open whenever its available tools change. On receipt, the proxy calls `tools/list` on that server again and rebuilds the prefixed entries.